**Responding when Anthropic asks for changes to a connector**

During review of a connector for the Claude directory, Anthropic may request changes. The author reads the reviewer's feedback, deals with it and resubmits, all from the detail page for that submission. To reach the page, open the submission from the list in the developer portal's submissions dashboard, where each of the organization's submissions is shown with the status it currently has.